Bigger must be better, reasons a developer at a climbing gym, so he sets the virtual display for his membership-renewal agent to 2560x1440. The agent spends its day in a browser-based admin panel and occasionally opens a desktop spreadsheet program.

For Claude's computer use tool, smaller displays are the recommended choice. Web applications like the admin panel call for 1280x800 or 1366x768. General desktop tasks like the spreadsheet work call for 1024x768 or 1280x720. Resolutions above 1920x1080 should be avoided to prevent performance issues, and his setting is past that line. As most of the work is in the web application, 1366x768 is a fitting pick. If he keeps a higher resolution anyway, his code has to scale coordinates accurately between the screenshot Claude sees and the display where clicks happen.